Confident that declined requests now always get a second try, a developer deletes the refusal handler from a lab-inventory assistant. The assistant returns schema-shaped records and calls tools through the SDK's beta tool runner.

The handler should come back. Server-side fallback (beta, Messages API) retries a refused request on another model, but two parts of this design weaken that. With structured outputs or strict tool use, a refusal can arrive with no further fallback attempt. On a message thread, the API might skip a fallback model. The thread case is easy to miss here, because the SDK's beta tool runner uses a thread by default.

Keep `fallbacks` on the requests, and still check each response for a `stop_reason` of `refusal`. A `fallback_message` entry in `usage.iterations` shows whether a fallback model ran.